**What to know before creating an EFS workspace**

One setting becomes permanent, and one kind of data is ruled out, when a platform on Claude Platform creates a customer-linked workspace with Enterprise Frontier Safeguards (EFS). The excluded data is protected health information, which EFS has a rule against. Reading up on both points comes before creation, not after, because the setting stays on for good in that workspace. The feature that EFS enables there is Access Transparency.